Deciding which runs to trust was the easy half for the developer of a moving-company quote calculator. Still open is what a trusted GitHub Actions run becomes on Anthropic's side, in which workspace, and for how long.

The remaining fields of the federation rule answer that. In Workload Identity Federation (WIF), the rule governs the exchange of a GitHub identity token for a short-lived Anthropic access token for the Claude API. An example rule, with `match` trimmed to one condition:

```json
{
  "name": "gha-main",
  "issuer_id": "fdis_...",
  "match": {
    "subject_prefix": "repo:your-org/your-repo:ref:refs/heads/main"
  },
  "target": {
    "type": "service_account",
    "service_account_id": "svac_..."
  },
  "workspace_id": "wrkspc_...",
  "oauth_scope": "workspace:developer",
  "token_lifetime_seconds": 600
}
```

`issuer_id` points to the registered GitHub issuer, `target` names the service account, and `workspace_id` names the workspace. This example sets the scope `workspace:developer` and a token lifetime of 600 seconds.